**To save tokens, I was going to send small screenshots most of the time and full-size ones only for dense pages. Any downside with Claude's browser tool?**

Yes, because the screenshots are what tell Claude how big the viewport is. The browser use toolset (`browser_toolset_20260801`) on the Claude API declares no display dimensions. Supported models such as `claude-haiku-5-5` infer the viewport size from the images your application returns, and coordinates are pixels in that screenshot's space. Pick one size that fits the model's image limits and use it for every screenshot.

If tokens are the concern, a `read_page` accessibility tree read often costs fewer input tokens than a screenshot on a typical page.